The board-minutes skill in Anthropic's corporate-legal plugin tells Claude to end the draft with a pre-adoption note, which is stripped before the minutes are adopted. The note reads: "This is a draft for attorney review, not adopted minutes. Adopted minutes are the official record of board action and carry legal consequences — a licensed attorney reviews, edits, and takes professional responsibility before adoption. Do not adopt this draft unreviewed."